**Handover memo: the release pipeline for our custom skill (TypeScript)**

To the new owner: this pipeline publishes our custom skill through the Claude Platform Skills API, and a Managed Agents agent uses that skill.

**First release versus later releases.** We called `POST /v1/skills` once, because that request creates a new skill. Each release since then has used `POST /v1/skills/{id}/versions`, which publishes another version of the existing skill. Keep the release step on the second request.

**Paths the pipeline touches.** `/v1/skills/{id}/versions` is the collection of our skill's versions. The publish step sends `POST` to it (Create Version), and the verify step sends `GET` to it (List Versions). For one version, use `/v1/skills/{id}/versions/{version}`, which requires the skill ID and the version together. `GET` on that path is Get Version, and `DELETE` is Delete Version.

**How the agent finds the skill.** Skills are attached to the agent definition, here with the TypeScript SDK's beta client:

```ts
const agent = await client.beta.agents.create(
  {
    name: "Financial Agent",
    model: "claude-opus-5-6",
    system: "You are a financial analysis agent.",
    skills: [
      { type: "anthropic", skill_id: "xlsx" },
      { type: "custom", skill_id: "skill_abc123", version: "latest" },
    ],
  }
);
```

Our skill is the `type: "custom"` entry. Its `skill_id` is the ID from the Skills API, and the same value fills `{id}` in the paths above. The `type: "anthropic"` entry is an Anthropic skill, and its `skill_id` is a skill name. Other such names include `"docx"`, `"pptx"` and `"pdf"`.